**How many sessions one dream can read**

At least 1 and at most 100 session transcripts can feed a single dream, the asynchronous Claude API job (in beta) that turns past sessions into a reorganized memory store. No ID may appear twice, and sessions from another workspace than the dream's are not allowed. The order you send is not necessarily the order you get back, since responses sort the IDs. These rules govern the `session_ids` array of `sesn_...` values in the `sessions` input of `POST /v1/dreams`.

```json
{"type": "sessions", "session_ids": ["sesn_..."]}
```